**Q: Our Claude Console organization has the Safety Cases API available. I only want an admin key for cost reporting. How do I switch off its Safety Cases access?**

You can't exclude it. Any Console Admin API key created while the Safety Cases API is available to your organization can also read that organization's Safety Cases and respond to them. There is no option to drop this access, and a Console Admin API key has no scopes to choose. Your cost-reporting key will therefore carry Safety Cases access along with everything else. The control you do have is over people: limit who is able to create a key and who gets to hold one.